Fatima, a help desk lead at a telecom company, is asked to switch one contractor today, and four hundred support agents next month, so that their Claude access comes only from their teams. On a Claude Enterprise plan, that means setting each member's role to "Custom," a role with no default permissions.

Member roles can be changed by Owners, Primary Owners, and custom roles with the User Management permission set to "Can manage." Fatima holds such a custom role, so she finds the contractor, clicks the role dropdown, and selects "Custom."

For the agents, "Custom" can be assigned at scale by mapping an IdP (identity provider) group using group mappings. One caution applies: under SCIM directory sync with group mappings enabled, the mapping sets each member's role, and a role set another way reverts to the mapped role on the next full sync.